**Does the SMTP password go under `mail:` in the YAML, next to the username? Self-hosted Claude Managed Agents.**

No. `mail.password`, the password for the sign-in name in `mail.username`, is environment only. You set it as `CMA_MAIL__PASSWORD` in the server's environment and keep it out of the settings file. It has no default.

On Docker Compose, add it to `.env` in single quotes:

```text
CMA_MAIL__PASSWORD='your-password'
```

Write any single quote inside the password as `\'`. The password can't end with a backslash or have one right before a single quote. On Kubernetes, add the key `CMA_MAIL__PASSWORD` to the `cma-server-keys` Secret, or to the Secret named in `server.secretName` if that is set. Restart the server afterward.